**We can't add to Claude Tag Bundles in our organization, fine. But can I edit an existing credential to give it less access?**

Not through an update. For organizations with restricted changes, the Claude Tag API (beta, Claude Enterprise only) gives any add or update of a credential or domain entry the response for a request that adds, even when the change narrows or blocks access. An organization approved for a customer-managed encryption key (CMEK), for example, would get `400` `cmek_not_ruled_out`.

Deleting is the route that stays open: the restrictions don't prevent deleting a credential or domain entry, although an organization that uses CMEK can get a `403`. Keep in mind that you might be unable to add the entry back afterward.